**Q: Do I need the computer use beta header just to give Claude the bash or text editor tool? I'm on the `20250124` versions.**

No. On February 24, 2025, Anthropic released tool versions that decoupled bash and the text editor from the computer use system prompt. `bash_20250124` and `text_editor_20250124` have the same functionality as their previous versions, are independent of computer use, and need no beta header.

The computer use tool from that release, `computer_20250124`, does require one:

```
computer-use-2025-01-24
```

That version added command options including `hold_key`, `left_mouse_down`, `left_mouse_up`, `scroll`, `triple_click` and `wait`. A later text editor, `text_editor_20250728`, arrived on July 28, 2025 with fixes and an optional `max_characters` parameter that controls truncation length when viewing large files.